**Token API and Server JWT Signer (Zoom Plugin, Video SDK Unity)**

The Token API is one of two components that the Session Manager Script calls in the Zoom Plugin's Video SDK Unity architecture; the other is the Zoom Video SDK Unity Wrapper. The Token API in turn relies on a server-side JWT signer, labeled "Server JWT Signer". The design guidance in this Claude plugin pairs the arrangement with a rule: "Avoid direct credential logic in Unity client."